**When Linked billing customers can go uncapped**

A customer who saved a $50 USD monthly spend cap while a Linked billing app was in testing still has it after launch, but is now free to increase or drop it. People linking at this stage see a blank amount field, can pick **Continue without a limit**, and face no practical upper bound. Removing a cap in the Claude Console also works. These looser rules in the Claude Platform OAuth beta apply while the app is live, with status **Active**.